**We're moving from the Claude API to Amazon Bedrock. Do the rules for turning off thinking change there?**

They stay the same. Each of these models keeps its thinking-off type, and each allows it only at `high` effort or lower:

- Claude Opus 5 takes `disabled`.
- Claude Haiku 5.5 takes `disabled`.
- Claude Sonnet 5.5 takes `between_tools`.

Turning off thinking is a stable feature, and this rule holds on every platform that supports it: the Claude API, Amazon Bedrock, Amazon Bedrock (bedrock-runtime), Claude Platform on AWS, Claude Models on Google Cloud (both Anthropic managed and Google managed) and Microsoft Foundry. The thinking type and effort limit that you use for a given model on the Claude API carry over to Amazon Bedrock.